**Worked example: a round trip through Redacta**

Redacta is a Claude marketplace plugin that replaces patient identifiers and other personally identifiable information (PII) in text with labelled tokens. This example follows a short note that contains no patient data, only a URL, an IP address, a payment card and an account number.

**1. The starting text.** All four values are within Redacta's coverage. In addition to patient identifiers, the plugin handles general PII, and URLs, IP addresses, payment cards and account numbers are the examples its listing gives.

**2. Replacement.** Redacta puts a labelled token in place of each of the four values. According to the listing, this step, like all of the plugin's processing, runs locally in the server process. The listing also states that the plugin makes no network calls and stores nothing, and that "nothing leaves your machine."

**3. Restoration.** The change can be undone. Redacta is fully reversible via a token map, which lets the tokens be converted back into the originals. The note can thus regain its URL, IP address, payment card and account number.

**The tools.** The plugin provides three tools, named `redact`, `reinstate` and `self_check`.